Slack, Notion and Supabase are three plugins in the Claude Marketplace, each connecting its product to Claude. The Slack plugin sends messages, creates canvases and fetches Slack data. The Notion plugin connects a Notion workspace to search, update and power workflows across tools. The Supabase plugin manages databases, authentication and storage. All three are on the marketplace's "Most popular" list.